**Ways to pick an output style in Claude Code**

An output style in Claude Code sets Claude's role, tone, and response format for a session, and it can be chosen in three ways. One is the `/output-style` command. Another is a menu, either the terminal menu opened with `/config` or the menu in the VS Code extension. The third is editing a settings file yourself. The command and both menus write your selection to `.claude/settings.local.json`, which is the local project level of settings.